A student building his first web app sees gray text in the message field proposing exactly the next step he had in mind. He hits **Enter** and the text isn't sent, so he has been retyping the whole sentence by hand.

Retyping is unnecessary. In the **Code** tab of Claude Desktop, which is Claude Code, that gray text is a suggested prompt, and it has to be accepted before it can go out:

1. Press **Tab** or **Right arrow** to move the suggestion into the prompt box.
2. Change the wording if it needs adjusting.
3. Press **Enter** to send it.

Pressing **Enter** before step 1 doesn't send the suggestion. When he'd prefer to ask something different, he simply starts typing his own prompt, since the suggestion is visible only while the box is empty with nothing attached.